**From a stop signal to worker cancellation in Go and TypeScript**

Turning an interrupt or SIGTERM into an orderly cancellation is the entrypoint's job in a per-session, self-hosted Claude Managed Agents (beta) container. Go does it with a context that is cancelled when either signal arrives. TypeScript registers one-time process handlers that abort a controller. The context goes to `HandleItem`, and the controller's signal goes to the `EnvironmentWorker` on which `handleItem()` is called.

```go
ctx, stop := signal.NotifyContext(ctx, os.Interrupt, syscall.SIGTERM)
defer stop()
worker := environments.NewEnvironmentWorker(client, environments.EnvironmentWorkerOptions{Workdir: "/workspace"})
worker.HandleItem(ctx, environments.HandleItemOptions{})
```

```typescript
const controller = new AbortController();
process.once("SIGINT", () => controller.abort());
process.once("SIGTERM", () => controller.abort());
const worker = new EnvironmentWorker({ client, workdir: "/workspace", signal: controller.signal });
await worker.handleItem();
```